Fatima, a contractor automating a furniture shop's inventory screens, wants ready code that swaps old screen images for text only now and then.

Anthropic's article "Best practices for computer and browser use with Claude" (May 13, 2026) includes an example. It collects the positions of all `image` blocks and returns the messages unchanged if there are `keep_n + interval` or fewer, keeping the prefix stable for prompt caching. Otherwise it replaces a batch of older images with a text placeholder.

```python
def prune_old_screenshots(messages, keep_n=3, interval=25):
    image_positions = [
        (msg_idx, block_idx)
        for msg_idx, msg in enumerate(messages)
        for block_idx, block in enumerate(msg.get("content", []))
        if isinstance(block, dict) and block.get("type") == "image"
    ]
    if len(image_positions) <= keep_n + interval:
        return messages

    to_prune = image_positions[:-keep_n][-interval:]
    for msg_idx, block_idx in to_prune:
        messages[msg_idx]["content"][block_idx] = {
            "type": "text",
            "text": "[Image omitted]",
        }
    return messages
```